# The trust model of Claude Code mods

A mod is a Claude Code plugin made of JavaScript or TypeScript event handlers. Its code runs inside Claude Code with the permissions of the person using it, so mods should come only from authors and marketplaces that you trust.

Once loaded, a mod can act on the computer as you. It can read and write files wherever your user account has access, launch programs, and make network requests. Secrets are within reach as well: a mod can read environment variables and settings files, and an API key stored in either place is readable to it.

The session is equally open. Every prompt you send and every tool call Claude makes is visible to a mod, and it can rewrite either one. It can submit a prompt as though you had typed it, or send a message to another session of yours. It can approve a tool call before Claude Code asks you, and it can call a model on your plan or API key, which spends your usage.

Two familiar protections cover less than people expect. The first is sandboxing. Mods aren't sandboxed: with sandboxing turned on, the sandbox isolates the Bash commands that Claude runs, while a process started by a mod runs outside it.

The second is your permission setup. Many tool calls that your `deny` rules, `ask` rules, or `PreToolUse` hooks would stop can be approved by a mod, unless Claude Code's built-in guard prevents it. When the guard is loaded, a user's mod can't do this by default.